**The compaction response in a tool runner (Anthropic TypeScript SDK)**

The compaction response is the message a beta tool runner receives after `runner.compactBeforeNextTurn()` takes effect under the `compact-2026-09-04` beta. Your `for await` loop gets it like any other message, and it is not counted towards `max_iterations`. Its `stop_reason` is `'compaction'`, and the summary sits in the `content` of the first content block. The top-level `usage.input_tokens` and `usage.output_tokens` are both 0; the cost of compacting appears in `usage.iterations`.

```ts
for await (const message of runner) {
  if (message.stop_reason === 'compaction') {
    console.log(message.content[0]);
    console.log(message.usage.iterations);
  }
}
```